A freelance developer is building a reporting assistant for a bike rental business. The assistant should read from the client's Postgres database and never change it, and he needs to know what the settings file must contain.

His script uses the Claude Agent SDK with DBHub, a Model Context Protocol (MCP) server that lets an agent run SQL. He creates `dbhub.toml` next to the script:

```toml
[[sources]]
id = "production"
dsn = "${DATABASE_URL}"

[[tools]]
name = "execute_sql"
source = "production"
readonly = true
```

The `[[sources]]` block gives the database the ID `production` and takes its connection string from the `DATABASE_URL` environment variable. The `[[tools]]` block ties `execute_sql` to that database and makes it read-only. The last line matters, because an unrestricted `execute_sql` runs any SQL the agent emits, including writes.